`/v1/compliance/activities` is the path that returns the Compliance API Activity Feed on Claude Platform on AWS. Send it a `GET` request over HTTPS, signed with your AWS credentials, at the host `aws-external-anthropic.{region}.api.aws` with the header `anthropic-version: 2023-06-01`. Replace `{region}` with the region of one of your workspaces. The request below is shown without its signature:

```http
GET /v1/compliance/activities
Host: aws-external-anthropic.{region}.api.aws
anthropic-version: 2023-06-01
```